Two items are needed under either Foundry hosting option, and a third is added for deployments hosted on Azure, before Claude in Microsoft Foundry qualifies as an eligible service for protected health information:

- A Business Associate Agreement (BAA) with Anthropic
- An Azure subscription with the HIPAA configuration turned on, after a request to your Anthropic account team
- A BAA with Microsoft, when the deployment is hosted on Azure

Meeting these conditions makes the service eligible for Anthropic's HIPAA readiness arrangement.